Someone on Kenji's support team deleted an outdated help article, but an AI client still asks his server for it by its old address. His code currently answers with a success message whose text reads "sorry, gone", and the client treats that text as the article.

The Model Context Protocol (MCP) prescribes the reply for this case. Under specification version 2026-07-28, when a requested resource (data that a server shares under a unique URI) does not exist, the server MUST return a JSON-RPC error with code `-32602`, named Invalid Params. Kenji changes his handler to send:

```json
{
  "jsonrpc": "2.0",
  "id": 5,
  "error": {
    "code": -32602,
    "message": "Resource not found",
    "data": {
      "uri": "file:///help/old-article.md"
    }
  }
}
```

Earlier protocol versions used `-32002` for a missing resource, and clients SHOULD still accept it, but a server following version 2026-07-28 sends `-32602`.